**Briefing for Seller Central Account Owners and Administrators: Amazon Selling Partner**

**What it is.** The Claude marketplace lists Amazon Selling Partner as a plugin that connects Claude to an Amazon Seller Central account.

**Status.** The plugin is currently in beta.

**What its marketplace page claims.** Sellers can put questions to Claude on three subjects: sales, inventory and listing performance. The recommendations are said to rest on the seller's own data instead of generic advice. Every action is reviewed and approved by the seller, who does not have to switch back to Seller Central to do it.

**Bringing in other users.** One of the plugin's skills (named capabilities, each covering an area of work) is `invite-secondary-users`. It helps invite an account's secondary users to use the Selling Partner plugin. The people it serves are the account owner, an administrator or a permissions manager.

**Logistics.** For sending inventory to Amazon's fulfillment network, `fba-inbound-management` acts as an end-to-end guide. Its coverage includes creating an inbound plan, packing, placement, transportation, delivery windows and shipment confirmation.

**Finance.** A finished Amazon month is closed and reconciled by `finance-month-end-closer`. The skill retrieves monthly activity, payout statuses, settlements overlapping the month and balances that carry across month boundaries.

**Listing changes.** Ahead of any listing write, `listing-compliance` serves as a pre-flight compliance gate. It determines which Amazon listing requirements and regulatory requirements apply, drawing on categories such as FDA, EPA, CPSC, FCC, FTC, disclosures, GTIN and category gating.